Writing fake customer messages by hand has eaten a whole afternoon for a developer at a pet-grooming chain. His prompt has Claude pull the animal, service, and preferred time out of a booking request, and he wants a varied set of inputs to try it on. After a dozen invented messages about poodles, he has run out of ideas.

The Developer Console (console.anthropic.com) can do this work. On July 9, 2024, it gained the ability to automatically generate test cases for prompts using Claude. A test case is a sample input that a prompt is tried against. The developer can have Claude generate the cases for his booking prompt in the Developer Console. The same July 9, 2024 release also added an output comparison mode, which shows outputs from different prompts side by side.